**Effect of archiving on tagged projects**

Archiving, applied to a project tag key or to one of its values, does not touch any project. Every project keeps its tags, and the Claude Admin API (project tags beta) continues to return them. A request that sends a project the value it already holds is also unaffected: it succeeds every time and changes nothing, whether or not the tag key or the value has been archived.